Getting a readable summary of Claude's reasoning takes an explicit request on Fable 5/5.1/5.2, Mythos 5/5.1/5.2, Opus 4.7+ and Sonnet 5+. These models omit thinking display unless told otherwise, which leaves `$block->thinking` empty in PHP. The Anthropic PHP SDK opts in through `'display' => 'summarized'` in the `thinking:` array.

```php
$message = $client->messages->create(
    model: 'claude-opus-5-6',
    maxTokens: 16000,
    thinking: ['type' => 'adaptive', 'display' => 'summarized'],
    messages: [['role' => 'user', 'content' => 'Solve: 27 * 453']],
);
```